**Q: First project with Claude Managed Agents. I gave my agent a custom tool for looking up orders. My loop already deals with permission prompts and knows when to exit. Is anything missing?**

Yes: a branch for `agent.custom_tool_use`. That is the event for the agent's custom tool calls, so a call to your order-lookup tool shows up on the session's event stream under that name. Runtime code for a Claude Managed Agents session must handle each one, not only the first.

Treat it as a separate duty from permission prompts. Those are tool-use events with `evaluated_permission` set to `ask`, which you answer with `user.tool_confirmation`. A loop that covers confirmations and exit conditions still needs its own handling for `agent.custom_tool_use`.